**Registering the Vertex AI client in a service container**

*My PHP dependency-injection container builds services by calling their constructors, and it chokes on Anthropic's Vertex client. What should the definition look like?*

Point the container at a factory method. In Anthropic's PHP SDK, the constructor of `Vertex\Client`, the client for Google Vertex AI, is private, so `new Vertex\Client(...)` can't work for you or for the container. First install the package that the client needs:

```bash
composer require google/auth
```

Then have the service definition run this:

```php
use Anthropic\Vertex;

$client = Vertex\Client::fromEnvironment(
    region: 'global',
    projectId: 'my-project-id',
);
```

Replace `my-project-id` with your own project ID. The static `fromEnvironment()` call returns the client that the rest of the application uses.